**Placeholder secrets after moving the sandbox in-house**

A game studio's build agent relied on a convenient arrangement: its sandbox held stand-in values, and real keys were swapped in as requests went out. Now the studio plans to host the sandboxes on its own machines and wonders whether the arrangement comes along.

It doesn't yet. The arrangement is the `environment_variable` vault credential in Claude Managed Agents (beta, header `managed-agents-2026-04-01`), which stores an opaque placeholder in the sandbox and substitutes the real secret at egress, the point where an outbound request leaves. This credential type is not yet supported with self-hosted sandboxes.

The studio can reproduce the behavior by running a proxy of its own. The sandbox keeps placeholder values, and the proxy replaces them with the real secrets at egress.